# Glossary: Terms Used When Fixing Preserved-Thinking Breaks (Claude API)

**Preserved thinking.** A check on models including Claude Fable 5.2, Claude Fable 5.1, Opus 5.5+ and Sonnet 5.5+. A replayed `thinking` block is valid only if the `system` prompt, `tools` and earlier messages match those that it was produced under.

**History edit.** Any change, between requests, to something already sent.

**Accidental edit.** A history edit that nobody needed. Typical cases are a timestamp rendered into the system prompt or a plugin arriving inline on the second request. The remedy is outright removal.

**Deliberate edit.** A history edit that the product intends, such as a compaction it relies on or a reset that the user invokes to start a new conversation. It is swapped for its append-only form. When no such form exists yet, the edit is measured and a decision follows.

**Append-only form.** A way to reach the same effect without altering earlier content, for instance delivering a mode's instructions as an appended message.

**`block_binding`.** An object nested in the request's `thinking` object, available under the beta header `thinking-binding-controls-2026-08-01`:

```json
"thinking": {"type": "adaptive", "block_binding": {"prefix_mismatch_behavior": "error"}}
```

**`prefix_mismatch_behavior`.** The field inside `block_binding`, to be written under exactly this name. The accepted values are `"error"` and `"drop_block"`.

**Thinking type.** The value of `thinking.type`, which determines whether `block_binding` is accepted. On a model that runs the check, pair it with `adaptive`. Combining it with `"disabled"` returns a 400 on every model, `enabled` is a 400 on Claude Fable 5.2, and the `"between_tools"` type of Claude Sonnet 5.5 rejects the object.